# Replacing your own CA for an MCP tunnel

A Claude Enterprise MCP tunnel depends on a certificate authority (CA) that signs the proxy's server certificate. Some teams supply that CA together with its key, through `caSecret` in the Helm values or `--ca-dir` in the Docker Compose `setup` service. The procedure called **Replace your own CA** is meant only for those installs, because its steps place the CA key in the deployment.

That placement decides which CA to use. Anyone with read access to the namespace's Secrets on Kubernetes, or to `data/` on Docker Compose, can read the key. The company CA therefore stays out of the deployment, and the tunnel gets a CA created for it alone.

Timing follows from the certificate lifetime. The setup component issues every server certificate for 90 days, and it refuses a CA that expires sooner than that. A replacement should be finished more than 90 days before the supplied CA expires.

The work proceeds in a fixed order:

1. Print the old CA's fingerprint and record it.
2. Create the new CA.
3. With an Owner, add the new CA to the tunnel.
4. Issue a server certificate from the new CA.
5. Check that certificate, then restart (Helm) or reload (Docker Compose) the proxy.
6. Move the new `ca.key` from the directory where it was created to your secrets manager.
7. When each install serves the new certificate, test the tunnel with a tool call.
8. Ask an Owner to revoke the old CA.

On Helm, a last step deletes the old CA's Secret. The fingerprint from step 1 identifies which entry under **Certificates** to revoke in step 8.